analyzing-financial-statements, a custom skill for Claude in Anthropic's claude-cookbooks repository, sets out five best practices for ratio analysis. Data completeness should always be validated before calculations. Missing values should be handled appropriately, by using industry averages or excluding them. Industry context should be considered when interpreting ratios. Period comparisons should be included for trend analysis, and unusual or concerning ratios should be flagged.